The PubMed connector, also called the PubMed integration, is a remote connector for Claude. It links Claude directly to the PubMed database, which the U.S. National Library of Medicine maintains and which holds over 36 million citations for biomedical literature. Once it is connected, Claude can read abstracts and full papers to clarify experimental approaches, identify key findings, judge whether work is novel or applicable, and surface specific papers that deserve deeper exploration.